A grocery delivery startup clears abandoned carts once a day. Kofi, who runs the backend, recorded that rule in a team wiki. The AI assistant that builds carts for shoppers never reads the wiki, so it has no way of knowing that a cart started on Monday is gone by Wednesday.

The place for that rule is the description of the tool that creates the cart. In the Model Context Protocol (MCP), specification version 2026-07-28, a server that keeps state across tool calls returns a handle, an identifier such as `basket_id`, from a creation tool. Handles outlive any single connection. The specification's non-normative guidance therefore says the server's retention policy should be stated in the creation tool's description, so the model can see it when deciding to create state.

Kofi edits the `description` of his `create_basket` tool to include the sentence "baskets expire after 24 hours of inactivity."